When an organization has several OpenTelemetry destinations in the Claude API, a label that people can read helps tell them apart. Such a label needs at least 1 character and can run to 255. It isn't required, so `POST /v1/organizations/telemetry_destinations` works with or without it. You set it in the request body with the `display_name` parameter.

```json
{ "display_name": "Production traces" }
```